A developer at a telecom counts 30 GitHub organizations in the repository lists for her team's Slack assistant, adds one more, and receives `repository_limit_exceeded`. By her count there was room.

The counting rules for a Bundle, the access set in the Claude Tag API (beta, Claude Enterprise only), can explain it. The limit of 1,000 entries per list counts an `owner/*` entry once. The other limits also count access that the lists leave out. Those limits are 32 GitHub organizations and personal accounts, 5,000 individually named write-access repositories, and 5,000 read-only repositories, the last two per organization or account.

Unlisted access includes a personal account's repositories and a GitHub organization that was disconnected. Such access stays even when both lists are cleared, so she should review and change it in claude.ai.